Halfway through a Saturday sale, the agent that rewrites product descriptions for a furniture retailer starts deleting image files from the catalog repository. Three of its sessions are active, and nobody on the team knows what set it off. The investigation can wait, but the deletions can't.

Because the retailer runs a self-hosted Claude Managed Agents server, it can pause the agent. A pause interrupts the agent's running sessions and refuses new work until someone unpauses the agent, so it suits stopping an agent before the cause is known. The request is a `POST` to `$ANTHROPIC_BASE_URL/v1/agents/<agent_id>/pause` on the retailer's own server.

The team should know two limits. A pause can't stop a compromised sandbox, so they might also have to stop the sandbox themselves. A pause also ends the sessions' sandboxes, and unpausing won't restore processes, logs, or files outside a `/workspace` volume.